Late in a long refactoring session, Amara suspects that her conversation with Claude Code has grown too big. She also has a very large set of changes that a review command has refused, and she wants to know what made it too large.

Claude Code 2.1.216 made three messages more informative. In that release, `/context` began showing an explicit warning when the conversation exceeds the context window, and a failed `/compact` began displaying as an error. The release also improved the `/ultrareview` diff-too-large error, which shows the configured limits, the measured diff size and the largest contributing files.

Amara runs `/context` and looks for the warning. If she tries `/compact` and it fails, she sees an error. When `/ultrareview` rejects her diff, she can compare its measured size with the limits and see which files contribute the most.